The inventory-planner skill in Anthropic's small-business plugin calls the asymmetry between its two planning rates deliberate. `stockout_velocity`, the higher of the 7-day and 28-day sales rates, drives stockout dates, which the skill wants pessimistic: being early costs a little carrying cost, while being late costs the sale and sometimes the customer. `sizing_velocity`, the 28-day rate, drives reorder quantities, which the skill wants sober. In its words, "Sizing 60 days of stock off a one-week spike is how cash gets buried."